**Q: What actually happens over the life of a WebSocket connection between Claude Code and a plugin's MCP server?**

Five stages make up the lifecycle, according to the plugin-dev toolkit's reference on MCP (Model Context Protocol) server types.

1. **Handshake:** the connection begins with a WebSocket upgrade request.
2. **Connection:** a persistent bidirectional channel is established.
3. **Messages:** traffic travels as JSON-RPC over WebSocket.
4. **Heartbeat:** keep-alive messages are exchanged.
5. **Reconnection:** it happens automatically on disconnect.

This lifecycle applies to servers that a Claude Code plugin declares with `"type": "ws"` and a `wss://` URL.